Before adding anything new to her setup, a freelance developer named Hana likes to know what she is getting and which outside address it talks to. A client has suggested a tool that makes narrated videos of web apps, and she wants to see its parts first.

The tool is Screen Browser, a plugin in the Claude marketplace on claude.com. Its listing has a "What's included" part that names two items:

- **Screenbrowser**, with a capital S, is the connector. It connects to `mcp.screenbrowser.com`.
- **screenbrowser**, in lowercase, is the component for recording a video of a web app with Screen Browser.

The two names differ only in the first letter's capitalization, so Hana tells them apart by what each does. The address she was looking for is `mcp.screenbrowser.com`, listed under the connector, and the video recording task is described under the lowercase component.